**My Python handler swallows every bad request as a "Skill problem", which hid an unrelated bug. How do I separate them?**

With the Anthropic Python SDK, catch `anthropic.BadRequestError` around `client.messages.create(...)`, check whether the error text contains `"skill"`, and re-raise everything else:

```python
import anthropic

client = anthropic.Anthropic()

try:
    response = client.messages.create(
        model="claude-opus-5-6",
        max_tokens=4096,
        container={
            "skills": [
                {
                    "type": "custom",
                    "skill_id": "skill_01AbCdEfGhIjKlMnOpQrStUv",
                    "version": "latest",
                }
            ]
        },
        messages=[{"role": "user", "content": "Process data"}],
        tools=[{"type": "code_execution_20250825", "name": "code_execution"}],
    )
except anthropic.BadRequestError as e:
    if "skill" in str(e):
        print(f"Skill error: {e}")
    else:
        raise
```

Your Agent Skill handling goes in the `if` branch. The bare `raise` lets other bad requests propagate instead of being mislabeled.